Late on a Friday, Declan cleaned up old projects and took the wrong Model Context Protocol (MCP) server out of the public listing with this command:

```bash
mcp-publisher status --status deleted --all-versions --message "Project archived" \
  io.github.my-username/my-server
```

On Monday, users ask why they cannot find it, and Declan wonders whether he must publish everything again under a new name.

He does not have to. In the MCP Registry, currently in preview, deletion is a status and can be reversed: a deleted server is restored by setting its status back to `active`. This works because the `deleted` status only hides a server from default API listings and discovery. The metadata itself is never permanently removed from the registry, so Declan's entry is still there, waiting for its status to change from `deleted` to `active`.